**How long a helper's token is reused in Claude Desktop on 3P**

For one hour by default, Claude Desktop on 3P reuses the output that an organization's credential helper printed. That helper is a local executable, configured through `inferenceCredentialHelper`, which supplies the token for the configured inference provider. Its result goes into a cache whose lifetime is counted in seconds and starts at 3600. An administrator who wants a longer or shorter cache lifetime changes the key `inferenceCredentialHelperTtlSec`, keeping in mind that 120 seconds or less disables the per-turn expiry check.